**MCP Apps**

MCP Apps are interactive UI applications that render inside Model Context Protocol (MCP) hosts such as Claude Desktop. A host is the application in which the user holds the conversation. With MCP Apps, an MCP server can return an interactive HTML interface, and the host shows it directly in the chat. Data visualizations, forms and dashboards are typical examples. The feature exists for cases where a text response is not enough, because the user needs to interact with the data and not only read about it.